# Decision guide: gateway or authorization server in Claude Tag

Claude Tag's federated agent access offers gateways and authorization servers as two of its connection types for Claude in Slack channels. Both draw on your organization's registered addresses, and these questions help you choose.

**Is the address already connected?** A registered address can serve as a gateway or as an authorization server, but never as both. Pick one role per address.

**How many addresses are left?** There are places for 5 registered addresses. Removing an authorization server doesn't release its place, because its audience address remains in the **Gateways** table. Remove it from that table as well to free the place.

**Are you sure of the audience?** For an authorization server, the token audience is fixed once the server is connected. It is the issuer identifier in the form you entered it, which must be an HTTPS URL on the same host as the token endpoint and under the same address rules. With the issuer identifier left empty, the audience is the token endpoint URL exactly.

**Do you want a check from the console?** For a gateway, the console's connection check is the only means of having Anthropic send a token before Claude does. Token endpoints have no such check. An authorization server performs the subject check on its own: it must accept only your agents' full subjects, or at the least require that each token's subject starts with your organization's **Subject prefix**.

**How will you test?** You can't request a test token for your own use, whichever type you choose. Test end to end by following the Verify step for that connection type.